**I'm listing what Anthropic keeps about our staff and our org under the Enterprise Admin Console for Claude Desktop. What account and organization details belong on the list?**

For people, Anthropic stores user accounts (name and work email), group membership, and administrator roles. It also keeps each request to join your organization and each invitation, including the invited person's email address and role.

For the organization, it stores **Organization settings** such as:

- your name and logo
- allowed email domains and how people can join
- your IP allowlist
- session length
- your help contact's name and email address
- single sign-on and SCIM connections

The Claude Desktop configuration that administrators save is stored by Anthropic as well.